The nightly job at a print shop kicks off a cleanup of its order-taking agent's notes and immediately tries to read the result. It finds an empty list and several nulls, and the developer wonders whether the request was rejected.

It was accepted. Dreams in Claude Managed Agents (research preview, Claude API) are asynchronous jobs that reorganize a memory store using past sessions. The create request responds with the full `dream` resource in its starting state. The relevant fields look like this:

```json
{
  "status": "pending",
  "outputs": [],
  "session_id": null,
  "created_at": "2026-04-29T17:04:10Z",
  "ended_at": null,
  "archived_at": null,
  "error": null
}
```

Of the three timestamps, only `created_at` has a value at this point. A `pending` status means the dream was created and queued, so the nightly job should keep the dream's ID and poll it for status.